**Q: My understanding is that the Saypage plugin for Claude hosts the pages it makes and can DM them to people who comment a certain word. Have I got that right?**

Yes, both parts match what the plugin's Claude marketplace listing says. Saypage builds web pages and hosts them on your own saypage.page address. The page types that the listing names are link-in-bio pages, menus, guides and recipe pages. For delivery, the listing says that the plugin sends those pages by Instagram DM (direct message) to followers who comment a keyword. A recipe page, for example, could go to each follower who comments the word you chose.